Hosts of a video session need to see who is present and to mute or remove people, while participants want to send messages, react with emoji, raise a hand, manage devices, check quality statistics and pick a theme. Four out-of-the-box features meet those needs: Participants, Chat, Reactions and Settings. They belong to the Zoom Video SDK UI Toolkit, according to the pre-built video UI guide in the partner-built Zoom plugin of Anthropic's knowledge-work-plugins repository, which notes that the chat is in-session messaging with emoji support.